Three tools at a moving company share one access rule that an administrator just enabled for every workspace: an SDK-based quote writer, a shell script sending raw requests, and an `ant` CLI job. All three start failing with `401`, and the Claude Console's authentication history shows `workspace_id_required`.

In Workload Identity Federation, that deny reason means the federation rule is enabled for all workspaces or for more than one, and the token exchange named none. Each tool has its own fix.

The quote writer using the Anthropic SDK sets an environment variable:

```bash
export ANTHROPIC_WORKSPACE_ID="wrkspc_..."
```

The script adds the `workspace_id` field to its `POST /v1/oauth/token` body. The `ant` CLI job sets `workspace_id` in a federation profile and sets `ANTHROPIC_PROFILE` to that profile's name. In every case the value is the `wrkspc_...` ID the token should be scoped to.